Knowing when a message begins, when each piece of content opens, grows and closes, and when the whole reply is over is the developer's job if Claude Messages API streaming is consumed without an SDK. The message begins at `message_start`. Each content block, and there may be several, runs from `content_block_start` through its `content_block_delta` events to `content_block_stop`. At least one `message_delta` follows, and `message_stop` finishes the response. Anthropic advises using its client SDKs for streaming mode; handling these events by hand is what a direct API integration requires.